**Q: What kinds of API key does the Claude API distinguish?**

A: Four. The Claude API's organization API key reference defines `APIKeyType`, which gives the type of an API key and takes one of these values:

```
APIKeyType = "legacy_admin" or "legacy_workspace" or "service_account" or "user"
```

Two of the values carry a `legacy_` prefix, `"legacy_admin"` and `"legacy_workspace"`, and the other two are `"service_account"` and `"user"`. Those last two strings also appear in the `type` field of `APIKeyCreatedBy`, a separate object in the same reference, where they describe the actor that created the object and not the type of the key.